**Enabling server-side removal of old tool results**

To have the Claude API drop stale tool output once an agent's context reaches a token threshold, a developer uses the beta header `context-management-2025-06-27`. The check happens on the server, so it does not depend on the model deciding to act. The feature behind this behavior is tool-result clearing, and its identifier is `clear_tool_uses_20250919`. Compaction has a separate header and identifier.